**.claude/skills/<name>/ and plugins**

`.claude/skills/<name>/` is the location in a repository where a Claude Code skill, a folder containing `SKILL.md`, is placed so that it ships with the code. For example, a skill called `secure-api-review` lives at `.claude/skills/secure-api-review/SKILL.md`. The repo is one of two distribution routes. The other is a plugin, which distributes the skill organization-wide.